**Q: What's `customId` for in a Claude batch request? Tempted to just track a list index in my Java code.**

The index won't work, because the Message Batches API returns results in any order. The custom ID is how you connect an answer to the request that produced it. In the Anthropic Java SDK, each item passed to `.addRequest(...)` is a `BatchCreateParams.Request` with two parts: `.customId(...)`, a label you choose, and `.params(...)`, the message settings.

```java
BatchCreateParams.Request request = BatchCreateParams.Request.builder()
    .customId("request-1")
    .params(BatchCreateParams.Request.Params.builder()
        .model("claude-opus-5-6")
        .maxTokens(16000L)
        .addUserMessage("Summarize climate change impacts")
        .build())
    .build();
```

When reading results, call `response.customId()` on each one and use that value as your lookup key. Never match by position.